**Q: Isn't Claude Code terminal-only? How do I point it at my repository?**

The terminal is one of two simple ways in. Claude Code is also built into Claude Desktop, the desktop app: open the Code tab and pick your repo.

If you prefer the terminal and have Claude Code installed there, change into the repository and run `claude`:

```
cd <your-repo>
claude
```

Either way, you can start on real work right away with no further setup. Try asking "walk me through how [module] works" or "look at my working diff and tell me what looks risky," with a real module name from your codebase in place of the brackets.